Some GitHub access held by a Claude Tag Bundle never shows up when its repositories are read, namely access to a personal account's repositories and access that Claude's GitHub App cannot use now. Such access survives an update, apart from a single case. If the update adds `owner/*`, the Bundle loses access to any repository in that GitHub organization which the App no longer reaches. This rule belongs to Update Bundle Repositories in Anthropic's beta organization API.